Moving a Claude artifact can change which people have an individual share on its folder or on an enclosing folder. Anthropic's Compliance API (`GET /v1/compliance/activities`) reports this on `claude_artifact_moved`, but only for individual shares. Access that comes solely through a group or organization-wide sharing is ignored, so a zero can hide real gains or losses, and a person counted as lost might keep access by another route. People with such a share only after the move are counted in `member_gained_count`, and those with one only before it in `member_lost_count`.